**Postmortem example: a per-call refusal middleware that never ran (Claude Fable 5.2, Go SDK)**

*Scenario.* A Go team calls Claude Fable 5.2 with a client built using a `bedrock.With...` option. The team wants refused requests to be served by another model.

*Symptom.* Some responses kept ending in a refusal, with no error anywhere. The handler spotted them by comparing `resp.StopReason` with `anthropic.StopReasonRefusal` and printing the structured `StopDetails` that such a response carries:

```go
if resp.StopReason == anthropic.StopReasonRefusal {
    fmt.Println(resp.StopDetails.Category, resp.StopDetails.Explanation)
}
```

*Background.* Refusal fallbacks are opt-in, so a refused request to Claude Fable 5.2 (`claude-fable-5-2`) simply stops until one is configured. The Go SDK has two mechanisms. The server-side `Fallbacks` parameter (beta) is documented only for the Claude API and Claude Models on Google Cloud (Anthropic managed). Everywhere else, the client-side middleware from `lib/betafallback` is the mechanism, so the team had chosen the right one.

*Cause.* A developer had attached `option.WithMiddleware(betafallback.BetaRefusalFallbackMiddleware(...))` to the individual call. For a client that uses a `bedrock.With...` or `vertex.With...` option, the middleware silently does nothing on a single call. It is equally inert when it is passed to `anthropic.NewClient` after that option.

*Fix.* The team moved the middleware into the `anthropic.NewClient` arguments, ahead of the `bedrock.With...` option.

*Follow-up.* While making the change, the team noticed that one state value was planned for the whole process. The middleware's state is per conversation, so each conversation now gets its own through `betafallback.WithBetaFallbackState(&betafallback.BetaFallbackState{})`.